**Mobile app data in Similarweb's Claude plugin: which tools?**

Two of the tools in the Similarweb plugin for Claude are mobile app tools, and both start with `get-app-`:

- `get-app-engagement-installs-penetration`
- `get-app-app-store-rank`

The first name refers to engagement and installs penetration, and the second to app store rank. The doubled "app-app" in the second name is how it appears in the Claude marketplace listing. They are 2 of the plugin's 22 listed tools, with the remainder named for websites, pages, and segments. The listing describes the plugin as offering real-time web, mobile app, and market data.